Claude asks for `get_weather`, and the response arrives with `stop_reason` set to `tool_use`. Your code stores the complete `response.content` so the `tool_use` block survives, runs the function, and replies with a `tool_result` whose `tool_use_id` matches the call. The next response might end in `pause_turn`; then you store its full content too and request again without running anything. Repeating these steps on the Claude API is the manual agentic loop. It also continues on `compaction` when `pause_after_compaction` is set.

```python
messages.append({"role": "assistant", "content": response.content})
```